**Preventing an unauthenticated LiteLLM gateway for the Claude Office add-ins**

Every request gets accepted, unauthenticated, when a LiteLLM proxy runs with no master key. An IT team using this third-party proxy as the LLM gateway for Claude for M365 avoids that by making the key available ahead of launch. The example configurations for Anthropic, Bedrock, Vertex AI, and Azure all take the key from the environment, so the value has to exist before the proxy starts. The variable they read is `LITELLM_MASTER_KEY`:

```yaml
general_settings:
  master_key: os.environ/LITELLM_MASTER_KEY
```